While setting up a saved request in an HTTP testing tool, a junior developer at a design agency reaches the header fields and does not know which date to enter for the API version. He is trying to fetch the list of design files and slide decks that the agency's teams made with Claude. The endpoint for that is List Code Artifacts in Anthropic's Compliance API, `GET /v1/compliance/apps/code/artifacts`, which returns Artifacts owned by organizations under the parent organization. Its documented example request sets the `anthropic-version` header to `2026-10-21`, alongside the Compliance API key:

```
anthropic-version: 2026-10-21
Authorization: Bearer $ANTHROPIC_COMPLIANCE_API_KEY
```

He enters `2026-10-21` as the version and supplies his key in place of the variable. In the results, `artifact_type` tells him the kind, such as `claude_design` for Design or `claude_slides` for Slides.